**One Struct, Two Jobs: Typed Tool Inputs in the Anthropic Go SDK**

A tool offered to Claude needs a description of its input, expressed as a JSON schema, and the code behind the tool needs those same inputs as values it can use. In the Anthropic Go SDK's tool runner, a beta feature, a single Go struct serves both needs, and nobody writes the schema by hand.

Two imports are involved, and both paths contain `/v2`. The root package supplies the `anthropic` types, while `toolrunner` supplies the helper that builds runner tools.

```go
import (
    "context"
    "fmt"
    "log"

    "github.com/anthropics/anthropic-sdk-go/v2"
    "github.com/anthropics/anthropic-sdk-go/v2/toolrunner"
)

type NextTrainInput struct {
    Station string `json:"station" jsonschema:"required,description=The station name"`
}
```

The first job belongs to the tags. `json:"station"` names the property, and the `jsonschema` tag marks it required and describes it as "The station name". The schema is generated from these tags.

The second job appears in the handler, the function that does the tool's work. Its parameters are a `context.Context` and the struct itself, so the code reads `input.Station` as an ordinary string.

```go
trainTool, err := toolrunner.NewBetaToolFromJSONSchema(
    "get_next_train",
    "Get the next departure from a station",
    func(ctx context.Context, input NextTrainInput) (anthropic.BetaToolResultBlockParamContentUnion, error) {
        return anthropic.BetaToolResultBlockParamContentUnion{
            OfText: &anthropic.BetaTextBlockParam{
                Text: fmt.Sprintf("The next train from %s leaves at 09:40", input.Station),
            },
        }, nil
    },
)
if err != nil {
    log.Fatal(err)
}
```

`NewBetaToolFromJSONSchema` takes its arguments in a fixed order: name, description, handler. The handler returns a pair, an `anthropic.BetaToolResultBlockParamContentUnion` and an `error`. A text result goes in the union's `OfText` field as a pointer to `anthropic.BetaTextBlockParam`. Building the tool can fail, which is why `err` is tested before `trainTool` is used.